**Questions about rollouts and the `spawn-runner` hook**

These answers cover Claude Code self-hosted environments, in public beta on Team and Enterprise plans. The orchestrator runs the `spawn-runner` hook to start on-demand runners and, from Claude Code v2.1.318, tells it why through `CLAUDE_RUNNER_SPAWN_REASON`.

*Why do sessions show `runner_lost` after we roll out runners?*
The value means that the runner holding the session stopped reporting to Anthropic, deregistered, or was deleted. Your own rollout or scale-down can cause that, and so can a node eviction, an out-of-memory kill or a spot reclaim. Find which one stopped the runner or cut it off.

*Does `hook_failed` after an orchestrator restart prove that the hook is broken?*
No. It means the orchestrator reported the previous request as failed and retryable. A hook that exited 1 or outlasted `--hook-timeout` produces it, and so does an orchestrator that returned the request without running the hook, for example while stopping.

*When does an orchestrator started with `--shutdown-drain-sec` actually exit?*
After `SIGTERM`, it exits once the poll already sent and every hook are done. If the configured seconds expire first, unfinished hooks get `SIGTERM` and it exits. Sending a second `SIGTERM` or any `SIGINT` skips the wait. The flag requires v2.1.299 or later.

*How can we see what a stop affected?*
Find the log line containing `[runner:orchestrator] stop summary:`, which tallies hooks and spawn requests by outcome.

*Should the hook skip spawning for certain reasons?*
It should start the runner for every value. Read the variable as `"${CLAUDE_RUNNER_SPAWN_REASON:-}"`, since it can be unset, and give any branching a default case, since Anthropic can add values.